**Q: I'm new to government proposals. I thought the GovTribe proposal skill only wrote drafts, so would I still have to build the compliance checklist myself?**

Draft responses are only one of its outputs. The `govtribe-proposal-workflows` skill, part of the GovTribe plugin in the Claude marketplace, takes government solicitations and amendments and turns them into five kinds of material: compliance checklists, requirement matrices, annotated outlines, proposal workbooks and draft responses. The plugin's listing says to use the skill for proposal compliance, so the checklist is within its scope.

It is also the GovTribe skill meant for drafting. The descriptions of three others, `govtribe-deep-dive`, `govtribe-market-intelligence` and `govtribe-pricing-data`, each say not to use them for proposal drafting.